**Session budgets with async tools**

A session budget limits the cost of a Claude Managed Agents (beta) session. It matters for async tools, the feature that lets an agent keep working while tool calls run, because async tools can add runtime and token costs. The budget has to be set in the same request that creates the session and sets `async_tools` to `{"type": "enabled"}`. A budget can't be added to a session later.